An admin script that needs information about its organization on the Claude Platform has had an API route to that information since August 18, 2025. On that date, Anthropic added a new endpoint to the Admin API specifically for retrieving organization information. Its Admin API reference entry goes by the name Organization Info.